Deals, companies, people and meetings held in a CRM (customer relationship management) system can be queried from Claude with no need to switch apps, according to one listing in the Claude marketplace. The same listing says that conversation is enough to retrieve a record, create or update one, analyze the pipeline or generate insights. These claims describe Clarify, a CRM plugin for Claude.